Lena runs IT for a mid-sized software firm and has three requests on her desk. Designers keep downloading Drive files to upload them to Claude, engineers paste code diffs into chats, and sales staff copy in Outlook emails. She has started estimating how long custom integrations would take.

She can skip that estimate, because Claude offers pre-built connectors, which are ready-to-use integrations with popular enterprise tools. Three of them match her requests:

- **Google Drive** lets people access, search and reference Drive files in conversations.
- **GitHub** lets them browse repos, review pull requests (PRs), search code and manage issues.
- **Microsoft 365** connects Outlook, OneDrive, Teams and other M365 services.

The pre-built web connectors use Remote MCP (Model Context Protocol). These three are only part of the range, so Lena should check the full list for other tools in her Claude Enterprise rollout.